`access` is a read-only string on a `memory_store` resource in the `anthropic_beta_deployments` data source of the Anthropic Terraform provider. It reports the access mode for the memory store mounted into a deployment's sessions and has two available values:

```
"read_write"
"read_only"
```

The default is `read_write`. With `read_only`, the store is mounted as a read-only filesystem. The full path is `items.resources.memory_store.access`.